New sessions cannot be created from an environment that has been archived on the Claude platform. An environment reaches that state through a POST request to a path ending in `/archive`, with the environment's ID placed before it. In the beta Environments API this call goes by the name Archive Environment.

```
POST /v1/environments/{environment_id}/archive
```